To get a prototype running, Anselm copied one customer's signing key into a config file on his Claude connector's authorization server. He also added a shortcut that skips a few checks for the login provider he knows best.

Neither workaround suits Enterprise Managed Auth, available on Claude Team and Enterprise plans. A connector that accepts identity provider-issued assertions, the JWTs that a customer's identity provider signs under its own issuer URL, should get the signing keys through the issuer's discovery document. It should also run the same validation checks for every issuer: confirm that `iss` is registered for the workspace, verify the signature, and validate `typ`, `aud`, `client_id`, `exp` and `jti`. These assertions work with Okta today, but the implementation should suit any identity provider. Anselm replaces the pasted key with a discovery lookup and deletes the shortcut.